`SKILL.md` is the file that defines a skill in the example templates of the create-cowork-plugin skill, from Anthropic's knowledge-work-plugins repository. It opens with YAML frontmatter holding `name` and `description`. The description says when to use the skill and quotes phrases a user might say, such as "summarize this meeting", "review my changes" or "fix lint errors". Instructions or reference knowledge follow in the Markdown body.

```markdown
---
name: fix-lint
description: >
  Auto-fix linting issues in changed files. Use when the user asks to
  "fix lint errors", "clean up linting", or "auto-fix my lint issues".
---
```